`limit`, `page`, and `next_page` make up the cursor pagination used by many Claude API list endpoints. Each list response holds a single page of results in a `data` array. The `limit` query parameter sets the maximum number of items per page. The `page` query parameter accepts an opaque cursor taken from an earlier response. The `next_page` response field contains the cursor for the following page, or `null` once no results remain.